A developer who moves a Messages API workload between Claude models without choosing an effort level may not get the same level afterward. Effort is a setting that trades cost for intelligence, and its default depends on the model. Claude Opus 5.5 and Claude Haiku 5.5 default to `medium`. The model that starts a Messages API request at `high` when nothing else is chosen is Claude Fable 5.2.